The `oss-review` skill in the ip-legal plugin of Anthropic's claude-for-legal repository instructs Claude to determine the license of every package by reading the actual license text, not just the metadata. It gives two reasons. LICENSE files can be wrong: the file may say MIT while the headers say GPL, or the README may claim Apache when no license file exists. Package manager metadata can also be stale.